**Q: I heard Anthropic's Prompt Engineering Interactive Tutorial sticks to single prompts and never touches tools or retrieval. Is that accurate?**

No. Those topics appear in the appendix, titled "Beyond Standard Prompting," which follows the nine numbered chapters. It lists three subjects: Chaining Prompts, Tool Use, and Search & Retrieval. The README calls it an appendix of even more advanced methods, and the table of contents places it after Chapter 9, under the Advanced heading. As with the rest of the course in the GitHub repository anthropics/prompt-eng-interactive-tutorial, the appendix is unmaintained: the README's notice says the tutorial was written for models that have been retired.